A developer trying to reduce a Claude API bill might start by comparing per-token prices, but that number says nothing about whether the work gets finished or how many calls it takes. A sound comparison has to weigh the money spent alongside the quality of the result. The unit that captures both is cost per completed task, and Anthropic's cost guidance uses it in place of cost per token when judging any change.